**Q: Expiry is close on the server certificate we issued for a Claude Enterprise MCP tunnel. Should I plan for a proxy restart, and what's the sequence?**

A restart isn't part of a normal renewal, because the proxy loads the new certificate without one. Do the work before the expiry date, in this order:

1. From your certificate authority (CA), issue a new `tls.crt` and `tls.key` that meet the server certificate requirements.
2. Check the new certificate, and stop if it doesn't pass.
3. Write both files to each install of the tunnel.
4. Confirm that the proxy loaded the certificate.

The same procedure applies when you want to add a hostname. It's for tunnels that use your own certificates, where no job does the renewal and requests fail after expiry.